Outcomes, the Claude Managed Agents feature in which a separate grader checks an agent's output against a developer-written rubric, improved task success by up to 10 points over a standard prompting loop in testing that Anthropic reported on May 19, 2026. The largest gains came on the hardest problems. In Anthropic's internal benchmarks, outcomes also improved file generation quality, with +8.4% task success on docx and +10.1% on pptx.